**I'm rebuilding the threat-model tables from the Claude Cookbook vulnerability detection agent in my own prompt. I remember a "severity" column in the Threats table. Is that right?**

No, the Threats table rates each threat with `impact` and `likelihood`, and it has no severity column. The April 22, 2026 recipe, which uses the Python Claude Agent SDK with `claude-opus-4-7`, defines three tables in its threat-model schema:

```markdown
## 2. Assets
| asset | description | sensitivity |
## 3. Entry points & trust boundaries
| entry_point | description | trust_boundary | reachable_assets |
## 4. Threats
| id | threat | surface | asset | impact | likelihood |
```

Assets are rated by `sensitivity`. Each entry point names the trust boundary it crosses and the assets reachable from it. On a real repository, the entry-points table is what you would partition across parallel bug-finding agents.